# Decision guide: is canva-creator the right skill, and how will it run?

Anthropic's small-business plugin has a skill, canva-creator, that executes a whole campaign in one pass from an approved content brief. The questions below settle whether it applies and what shape the run takes.

**Does the request hand off or point at an approved brief?** Phrases such as "execute the campaign" or "build the campaign from the plan we approved" call for canva-creator. Requests such as "I need to post more" or "what should we post" come with no brief, and they go to social-content-engine, the skill that owns the standing calendar.

**Is the brief actually in hand?** It is the first of five pre-flight items checked before Stage 1, alongside the Canva tier, the HubSpot tier, brand assets and the generation budget. When no approved brief has been pasted or referenced, Claude asks whether the owner has one from the content-strategy skill or would like to write one now.

**Which Canva tier does the owner have?** On Enterprise, the skill says, designs can be autofilled from brand templates. On Pro or Teams there is no autofill API, so the template is picked manually from the user's library.

**Which HubSpot tier?** The skill names Marketing Hub Professional as the requirement for staging social posts. For Starter or Free, Stage 5 (HubSpot staging) is skipped in favor of a CSV export, covered in `reference/hubspot-staging.md`.

**How many designs are projected?** Above 30, Claude recommends single-candidate mode upfront, since large campaigns run out of headroom fast. The owner can set 1, 2 or 3 candidate designs per row before Stage 1, and saying "single candidate" selects 1. That number stays locked for the whole session.